**The `slack_channel` level under `sources.model` and `sources.reply_mode`**

`slack_channel` is one of the settings levels nested under `items.sources.model` and `items.sources.reply_mode` in the `anthropic_beta_claude_tag_slack_channels` data source of the Anthropic Terraform provider (public beta). The `sources` object says which level each setting's value comes from. In both places, `slack_channel` contains a single read-only string, `slack_channel_id`, which is the channel's identifier and starts with `slch_`.

```text
items.sources.model.slack_channel.slack_channel_id
items.sources.reply_mode.slack_channel.slack_channel_id
```